# How an Agent Decides to Load a Skill

In the Agent Skills standard, a skill's instructions live in a file named `SKILL.md`. The frontmatter at the top of that file holds a `description` field, and agents rely on this field as their primary mechanism for deciding whether a skill belongs in the current task. A skill that is never activated provides no help, so the description matters a great deal.

The reason lies in a technique called progressive disclosure, which agents use to manage their context. When an agent starts, it reads just two items from every available skill: the `name` and the `description`. That is enough to judge when a skill might be relevant. Only when a user's task matches a description does the agent bring the complete `SKILL.md` into context and follow what it says.

As a result, triggering rests wholly on the description. The instructions in the body cannot argue for their own use, because the agent has not read them yet. A description that fails to say when the skill is useful leaves the agent unaware that it should reach for the skill.

Descriptions fail in two opposite directions. One that is under-specified causes missed activations on tasks where the skill was needed. One that is over-broad causes activations on tasks where the skill does not belong.

A matching description does not guarantee activation. Agents typically turn to skills only when a task calls for knowledge or capabilities beyond what they can manage alone. The one-step request "read this PDF" may not trigger a PDF skill, even with a perfectly matching description, since basic tools are enough for it. Wording has its real effect on tasks that need specialized knowledge, such as an unfamiliar API, a domain-specific workflow, or an uncommon format.